**Questions about MCP settings across Managed Agents SDKs**

*What does an `mcp_toolset` do?*
In Claude Managed Agents (beta), it is the entry in an agent's `tools` array that corresponds to one declared Model Context Protocol (MCP) server. Its `default_config` object and `configs` array apply to the tools which that server exposes.

*Which tool name belongs in `configs`?*
Use the bare name exactly as the server reports it, such as `get_issue`. Besides `name`, an entry may hold only `enabled` and `permission_policy`.

*Why can't I find `mcp_servers` in the Go SDK?*
Go spells it `MCPServers`, and the toolset's server reference is `MCPServerName`. C# uses `McpServers` and `McpServerName`. Java and PHP use `mcpServers` and `mcpServerName`.

*How are the toolset options spelled outside Python?*
Java and PHP developers write `defaultConfig` and `permissionPolicy`. In C# and Go, the same options are `DefaultConfig` and `PermissionPolicy`.

*Why does every MCP tool call wait for a person?*
The toolset's permission policy defaults to `always_ask`, which requires user approval ahead of each call. Setting the permission policy field changes this. On Amazon Bedrock the default is different.

*How do I block one tool and keep the others?*
Skip the default configuration and disable that tool in `configs`. In JSON:

```json
{
  "type": "mcp_toolset",
  "mcp_server_name": "github",
  "configs": [{ "name": "delete_repository", "enabled": false }]
}
```